**List projects (Compliance API)**

`GET /v1/compliance/apps/projects` is the List projects endpoint of Anthropic's Compliance API. It returns project metadata, such as each project's name, identifier and timestamps, and it accepts filters that narrow the results. The response is sorted chronologically by `created_at` in ascending order, so the earliest-created project in the result set comes first and later ones follow.